A paralegal splits long case files into pieces before giving them to Claude Desktop, because she assumes a whole file will not fit. Her firm serves Claude Desktop from a Claude apps gateway, and she asks the administrator whether a larger context window is available.

It may already be in her model picker. When the gateway server runs Claude Code v2.1.284 or later, the picker offers a 1M context option for each listed model that can run with a 1M context window. That group includes Claude Opus 4.6 and later, Claude Sonnet 4.6 and later, and the Fable models. The option is the model's `[1m]` variant. If she sees none, the administrator should check the gateway version first. A `models` entry also gets no option when an upstream maps it to a model without 1M support, or when the entry names no Claude model.